`SameSite=Lax` is the setting needed on the cookie that ties a Sign in with Claude attempt to the user's browser. That cookie links the browser to three stored random values: `state`, `nonce` and the PKCE (Proof Key for Code Exchange) code verifier. It must arrive on the redirect from `auth.claude.com`, which is the reason for `Lax`. It can be a cookie of its own, so the app's main session cookie can stay `SameSite=Strict`. Sign in with Claude is a Claude Platform beta.